Finding screening times on a film festival's programme page currently starts with a picture every time, followed by another step to work out what can be clicked. The developer, using `claude-sonnet-5`, wants fewer input tokens and fewer steps.

The browser use tool (`browser_toolset_20260801`) offers `read_page`, which returns the accessibility tree, the page's structured list of elements. For a typical page that read often costs fewer input tokens than a `screenshot`, and it comes with references such as `ref_2` that Claude can act on at once. The prompt can ask Claude to read first.

On a large programme page, the read can be narrowed with either of these inputs:

```json
{ "filter": "interactive" }
```

```json
{ "ref": "ref_2" }
```

The second reads one container's subtree. A screenshot remains the right choice when posters, visual layout, or rendering state are what Claude needs to judge.